An inventory software company wants anyone using Claude to look up stock levels through its MCP server, while its biggest clients ask for more access and settings tuned to their own warehouses. The developer, Leena, doesn't want those broader permissions in the version that everyone finds.

Anthropic supports offering two paths. Leena lists the connector in the Anthropic directory with safe, broadly applicable defaults. She then gives enterprise clients a separate URL carrying elevated permissions or tenant-specific configuration, which they add to Claude as a custom connector, meaning one entered by URL by a user or an organization Owner.

Claude treats that second URL as a custom connector even though the company also has a directory listing. As a result, Claude can mark the connector's open MCP Apps **Unverified**. Leena should describe both routes in her company's product docs.